**Claude won't publish a page for me in our client Slack channel. Why not?**

Most likely a Slack guest is in the channel and Claude Tag's **How should Claude work in channels with guests** setting is on **Channel only**. In that situation Claude still replies, but it doesn't publish artifacts, which are web pages hosted on claude.ai, for as long as a guest is present.

The fix is to make the request somewhere else: ask Claude for the page from a channel that has no guests in it. Note that **Channel only** takes effect where the **New** Claude Tag version answers. On a scope set to **Legacy (disabled)**, a channel with a guest is treated as **Restrict**, and Claude doesn't reply there.